**Handling data that cannot be validated against DeBank**

A TRES Finance balance check should not crash over one DeFi position whose ID is not extractable, so that position is skipped. Non-EVM wallets, such as Bitcoin, Tezos or Tron wallets, are passed over too and named in the report's "Skipped wallets" list. A wallet that holds assets yet returns an empty token list is treated differently: it gets flagged as suspicious. Claude receives these instructions from tres-asset-balance-validation, a skill in the TRES Finance plugin for Claude Code.